**How do I check that a customer-managed key I registered with Claude Platform actually works before I attach it, and how will I know why if it doesn't?**

Validate it. The Admin API's validate call for a customer-managed encryption key (CMEK) takes the external key ID that was returned at creation. In Python:

```python
client = anthropic.Anthropic()

validation = client.organization.external_keys.validate("ekey_<id>")

print(f"status: {validation.status}")
print(f"error: {validation.error}")
```

Success looks like this:

```json
{ "type": "external_key_validation", "status": "success", "error": null }
```

A `status` of `failure` comes with the reason in the `error` field, so read both fields. Validation is the second of the three setup calls, between creating the external key and attaching it to a workspace.